**Comparison: three kinds of check in the Didit MCP server**

The Claude marketplace listing for Didit, a plugin whose MCP (Model Context Protocol) server connects Claude to Didit's identity and fraud tools, describes three kinds of check. They differ in what they examine and in the question they address.

| Kind of check | Subject | What the listing names |
|---|---|---|
| Identity verification | Individuals | ID checks, biometric liveness, face matching |
| Business verification | Businesses | Registry lookups, beneficial owners, officer data |
| Screening | People, companies, wallets, transactions | AML and fraud risk |

Identity verification and business verification both establish who a party is, but they draw on different evidence. For a person, the listing says Didit relies on an ID check, a biometric liveness test and a face match. For a business, it says Didit uses registry lookups along with information on beneficial owners, meaning the people who ultimately own or control the business, and data on its officers.

Screening has the widest range of subjects. It covers people and companies, as the two forms of verification do, and it extends to wallets and transactions, which the listing mentions under neither form of verification. Its concern is risk of two kinds: AML, which stands for anti-money laundering, and fraud.

Alongside these checks, the listing describes ways to organize verification work. Users can create and manage verification sessions, and they can build verification workflows that include conditional branching and webhooks.